A lawyer at a small software company handles a strange mix of work in one week: a copied logo on a competitor's site, a contract with licensing terms, and a trademark coming up for renewal. She wonders whether one tool covers all of it.

The IP Counsel Plugin (`ip-legal`) in Anthropic's claude-for-legal GitHub repository is built for intellectual property practice across trademark, copyright, patent, trade secret and open source. It drafts and triages cease-and-desist letters and DMCA takedowns, whether she is sending one or answering one. It runs first-pass trademark clearance and freedom-to-operate triage, reviews the IP clauses in agreements, tracks registrations and renewal deadlines, and checks open source license compliance. Her logo dispute, her contract and her renewal each fall under one of those functions, and what the plugin produces is a draft for attorney review.